**Do I need to run `terraform apply` before every agent session, like spinning up a fresh worker?**

No. The Anthropic Terraform provider's resources for Claude Managed Agents are long-lived setup: you create them once, and they last across sessions. They are created in the workspace that the provider acts in. These types cover Managed Agents:

- `anthropic_beta_agent`
- `anthropic_beta_environment`
- `anthropic_beta_vault`
- `anthropic_beta_vault_credential`
- `anthropic_skill`
- `anthropic_beta_memory_store`
- `anthropic_beta_memory`
- `anthropic_beta_deployment`

Each type with `beta_` in its name calls a beta API. On the Claude API, your credential normally determines the workspace, and the provider block's optional `workspace_id` only checks it. The exception is a personal or service account key scoped to the organization, which acts in the workspace that `workspace_id` names.